**Q: Am I right that OpusClip in Claude can actually post the finished short, and write the text that goes with it?**

Yes, that matches its listing in the Claude marketplace. The OpusClip plugin can generate platform-ready social copy, meaning the written text for a social post, and it can either schedule clips or publish them. The destination is the set of social accounts that you have connected. All of this is done from chat in Claude. The listing says that the plugin supports complete workflows, running from a raw upload to a published short, so clipping a long video, refining the result, writing the copy and publishing it are all covered by the one plugin.